**Q: If my Clinical Trial Forecast run is set to files only, I assume I can say no when it asks for some website or another directory. Correct?**

Correct. The README for Anthropic's Clinical Trial Forecast skill advises refusing any other folder or website request that you did not expect, and notes that a files-only run needs neither. The one permission to grant is the run folder: when Claude Science asks for it, choose Read & write. The README also suggests staying nearby for the first few minutes after starting. Keep in mind that "files only" is an instruction to the agents and nothing enforces it; to be sure, the README says to turn off research connectors in Settings > Connectors.